**Q: I'd like Owkin's Pathology Explorer available in Claude Code, but I can't see it anywhere. What am I missing?**

Setup begins in Claude, and Claude Code then picks up the connector through your account. Work through this order:

1. Connect Owkin in Claude. For an individual user that means Settings > Connectors, finding "Owkin", clicking "Connect" and authenticating with Owkin credentials.
2. Sign in to Claude Code with that same Claude account. Run `/login` if you need to switch accounts.
3. Restart Claude Code.
4. Run `/mcp` and look for the Owkin connector in the claude.ai section of the list.

If the connector is not displayed there, select Show unused connectors, which appears at the end of the claude.ai section.